The Zoom Probe SDK performs browser, device and network readiness diagnostics. The `video-sdk/web` skill in the Zoom plugin for Claude recommends it as an optional readiness gate ahead of `client.join(...)`, the call that joins a Zoom Video SDK for Web session, when failed starts need to be reduced. The gate has three steps: run the diagnostics, evaluate a policy whose outcomes are `allow`, `warn` or `block`, and start the Video SDK join only when the policy allows.